`search_result` content blocks on Claude Platform carry the status Eligible for HIPAA readiness. These blocks give Claude passages from your own documents, each labeled with a source URL or identifier and a title, for citation in RAG (Retrieval-Augmented Generation) applications. The HIPAA status is listed simply as Eligible, whereas the feature's zero data retention status comes with a note that restrictions apply to Covered Models.